The cold-start-interview skill in Anthropic's corporate-legal plugin (claude-for-legal repository) states that "Sell-side posture is not buy-side reversed." In its description, counsel on the sell side of an M&A deal anticipates what the buyer will find and manages the outward flow of information, rather than reviewing inbound documents. The skill instructs Claude to flag this distinction if sell-side is active.